Three kinds of material can be mounted for a Claude Managed Agents deployment defined in Terraform: an uploaded file, a GitHub repository and a memory store. The Anthropic Terraform provider gives each kind its own optional nested attribute, named `file`, `github_repository` and `memory_store` respectively. All three belong to the `resources` attribute of the `anthropic_beta_deployment` resource. The fragment shows the memory store form.

```terraform
memory_store = {
  memory_store_id = "memstore_..."
  access          = "read_only"
}
```